**Q: Getting a 404 on approve for a `slir_` ID that I saved last week. The ID is definitely right. What else could it be?**

The requester may have left your organization. In the Claude Enterprise Admin API (public beta, for Enterprise organizations with usage credits enabled), both the approve and deny endpoints for spend limit increase requests return 404 in two cases: the request isn't found in the organization, or the person who submitted it is no longer a member.

Switching from `/approve` to `/deny` won't get around it, since both apply the same checks. Confirm the member's status, and confirm that your Admin API key belongs to the organization that holds the request. `GET /v1/organizations/spend_limit_increase_requests` also excludes requests from former members.